The eval-audit-and-sweep skill, from Anthropic's "Picking the Right Model" Code with Claude workshop, has a sweep phase that runs an eval across models and inference parameters. For its results it instructs Claude to produce three PNG plots. Pass rate (%) is the y-axis on every one. The x-axis is a per-task average that changes from plot to plot: output tokens on the first, agent cost on the second, and time to last token on the third. All three use one layout so that they read as a set.